After Claude Code edits one small notification service, a QA lead sees the entire test suite start up and time out, spilling pages of unrelated output. She wants only the affected checks to run.

Anthropic's May 14, 2026 guidance on large codebases recommends scoping test and lint commands per subdirectory. Running the full suite for a change to a single service causes timeouts and spends context on irrelevant output. The fix is to state, in the CLAUDE.md context file of each subdirectory, which commands apply to that part of the codebase.

The approach suits service-oriented codebases like hers, where each directory has its own test and build commands. Anthropic warns that in compiled-language monorepos with deep cross-directory dependencies, per-subdirectory scoping is harder to achieve and may require project-specific build configurations.